Is BM25 an upgrade from regex in the Claude API's tool search tool? No, the two algorithms shipped side by side as variants, and neither replaces the other. A request can spell out the date, using `tool_search_tool_bm25_20251119` or `tool_search_tool_regex_20251119`. It can also leave the date off and receive the latest dated version through the aliases `tool_search_tool_bm25` and `tool_search_tool_regex`.